Your worker ran the last tool call on your own host, the agent's task is done, and you wonder whether the record of the exchange is gone. It is still there. Claude Managed Agents treats a session as a stateful resource, so the transcript persists until you remove it by deleting it. This holds for sessions that target a `self_hosted` environment, the beta option that places tool execution on infrastructure you control.